**By the numbers: partner commitments to Claude certification**

Anthropic's announcement of July 23, 2026 listed how many people partner firms intended to put through the Claude Certification Program. The figures are commitments, plans and targets, not completed certifications.

**Global Premier partners** (the top tier of the Claude Partner Network) had the largest cohorts:

| Firm | Commitment |
|---|---|
| Accenture | 50,000 professionals across foundational, technical and specialized tracks |
| PwC | 30,000 |
| Capgemini | 20,000 |
| DXC | 20,000 |
| UST | 20,000 |
| Deloitte | 15,000 |
| KPMG | 15,000 |
| Cognizant | 10,000 developers and engineers |
| Infosys | 10,000 |
| TCS | 10,000 |

**Other firms named in the announcement:**

| Firm | Stated target |
|---|---|
| EPAM | More than 10,000 Claude-certified architects, including 250 specialized forward-deployed engineers |
| Wipro | 10,000 front-line delivery experts within 18 months |
| Ascendion | Its entire 8,000-person engineering team before 2027 |
| Globant | A practice growing toward 5,000 certified architects |
| Persistent | More than 3,000 certifications by the end of 2026 |
| Fractal | 2,000 certified practitioners |

Steve Corfield, head of global business development and partnerships, gave a rationale for certifying at this scale in the same announcement: "The companies that pull ahead over the next twelve months will be the ones with enough skilled people to put Claude to work on their hardest problems. Every major technology shift has been carried by a trained, trusted workforce, and AI is no different."